**Q: Does the litigation-legal chronology tell me what it couldn't find?**

Yes, under a heading called Gaps. In the working chronology produced by the chronology skill of Anthropic's claude-for-legal litigation-legal plugin, Gaps lists three things. The first is date ranges with no events. The second is events that would be expected to be documented but are missing, with the template's example being "contract amendments between 2024-06 and 2025-03 — not produced". The third is unreadable sources, meaning those declared in CLAUDE.md but not accessible in that run, such as "Everlaw production — no MCP connector; export needed".